Code review at a car rental company stalls on one branch of the sign-in handler. When an agent's credential comes from an unknown organization, or asks for more than it is allowed, the code throws an uncaught exception, and nobody has decided what the caller should see.

The credential is a workload authorization grant, a short-lived JWT that Anthropic posts to the company's OAuth token endpoint so that an agent in Claude Managed Agents can get an access token for the MCP server. The feature is in beta and available by request.

A token is issued only when every check passes: issuer, signature, type, audience, time, resource, account identifier, caller, scope and replay. If any check fails, the authorization server answers with a standard OAuth error such as `invalid_grant` or `invalid_scope`.